Choosing how to give Claude context comes down to what is being supplied. If it is background material, such as research documents, meeting notes, or specs, that Claude should have on hand throughout a set of related conversations, the right home is a project. If it is a procedure, with particular steps in a particular order and a methodology to be followed consistently on every run, it belongs in a Skill.